**Showing an error string in place of Claude's answer**

A customer of Anthropic's sample support chatbot (Anthropic Python SDK) gets a line starting with "An error occurred:" when a Claude API request throws an exception. `process_user_input`, the method for incoming messages, produces that line with a check that follows the first request and is repeated after the follow-up request in a tool turn:

```python
if "error" in response_message:
    return f"An error occurred: {response_message['error']}"
```

The checked value, `{"error": str(e)}`, comes from the `try`/`except` around `messages.create` in `generate_message`.